**Q: `Notes.ReadWrite` vs. `Notes.ReadWrite.All`: what's the difference? I want Claude writing to our team's notebook.**

For a team notebook you want `Notes.ReadWrite.All`. In the local Microsoft 365 connector for Claude Desktop, both scopes let Claude create, update, and delete OneNote pages; they differ in whose notebooks they reach. `Notes.ReadWrite` applies to the user's own notebooks, while `Notes.ReadWrite.All` applies to the notebooks of a team, a SharePoint site, or another user. OneNote scopes require Claude Desktop 19.9903.0 or later, and an earlier version rejects the whole connector entry. Grant admin consent in Microsoft Entra before listing the scope in `scope`. OneNote isn't available where `azureCloud` is `us-gov-high` or `us-gov-dod`.